# Zoom RTMS start and stop webhook events

`meeting.rtms_started`, `webinar.rtms_started` and `session.rtms_started` are the webhook events that start a Zoom RTMS stream, the last one being for Video SDK. Their counterparts `meeting.rtms_stopped`, `webinar.rtms_stopped` and `session.rtms_stopped` end it. The Zoom plugin's manual WebSocket example (anthropics/knowledge-work-plugins) keeps them in two arrays, and a comment there marks it as critical that the webhook handler respond 200 immediately, before any processing.

```javascript
const RTMS_EVENTS = ['meeting.rtms_started', 'webinar.rtms_started', 'session.rtms_started'];
const RTMS_STOP_EVENTS = ['meeting.rtms_stopped', 'webinar.rtms_stopped', 'session.rtms_stopped'];
```